A grant-proposal assistant got a `502` three seconds into renewing a nonprofit's Claude tokens. On another day, a renewal ran until its read timeout. The developer wants one rule for both. The nonprofits are on Linked billing, within the Claude Platform OAuth beta.

Anthropic's Python refresh sample calls both outcomes a lost refresh and allows one repeat of the same request, only within 4 seconds of starting the first:

```python
SECOND_REQUEST_DEADLINE_SECONDS = 4  # keep this under the 10-second read timeout

started = time.monotonic()  # just before the first request
# ... the first request was lost ...
too_late = time.monotonic() - started > SECOND_REQUEST_DEADLINE_SECONDS
```

The `502` gets its second try. The timed-out request doesn't, because it might still be running, and a deadline below the 10-second read timeout rules it out. The stored tokens stay on hold, and `RefreshOnHoldError` (never send this refresh token again) is raised, when the deadline has passed, when the second request hits a transport error, or when it returns anything but `200`.